**Finding Claude Tag domain entries that need approval**

*Some of our domain entries make Claude wait for a sign-off. Is there a separate event type or a flag for those in the Activity Feed?*

They use the ordinary rule events, and the `action` field identifies them. When such an entry is added, `ccr_agent_proxy_rule_created` has `action` set to `require_approval`, and a later `ccr_agent_proxy_rule_updated` shows that value as long as the entry still requires approval after the change. The other two values are `allow` and `deny`. To spot an entry that was switched to requiring approval, compare `action` with the previous event that has the same `rule_id`. The feed records these changes while the Compliance API is on. The Claude Tag API is a beta limited to Claude Enterprise organizations.